**`client.messages.create` without a budget: the Python baseline call**

`client.messages.create` in the Anthropic Python SDK, called with no `task_budget`, yields the usage data needed to size a task budget, the beta advisory token total for an agentic loop.

```python
import anthropic

client = anthropic.Anthropic()

response = client.messages.create(
    model="claude-opus-5-6",
    max_tokens=4096,
    messages=[
        {"role": "user", "content": "Review the codebase and propose a refactor plan."}
    ],
)
print(response.usage.output_tokens)
```

The printed number covers text, thinking and tool calls for this one Claude Opus 5.6 request. A loop makes several requests, so the value is summed over all of them, and appended tool-result tokens are added separately.